**Q: I'm new to this and just started the retrieval evaluation from the Claude Cookbook RAG guide. Do I have to sit through all 100 questions before I see any scores?**

No. The Python retrieval evaluation in the "Retrieval augmented generation" guide (published July 2, 2024) reports interim numbers once every 10 items. Each report gives the averages so far for precision, recall and Mean Reciprocal Rank (MRR). This line came from the recorded Level 3 run, which used summary indexing plus re-ranking with Claude:

```
Processed 60/100 items. Current Avg Precision: 0.4444, Avg Recall: 0.7194, Avg MRR: 0.8889
```

The interim values move around as more questions are scored. That same run, recorded with Claude 3 Haiku for generation, closed at 0.4367 precision, 0.6933 recall and 0.8650 MRR after item 100.